Suppose a setup script updates a workspace through the Claude Admin API so that its Sealed Safety Data goes to your Amazon S3 bucket, a feature of Enterprise Frontier Safeguards (beta), but leaves Anthropic Human Review running. An attach doesn't switch review off by itself. The remedy is one more entry inside `inference_data_privacy` in that same update, shown here in Python:

```python
"human_review": {"type": "disabled"},
```

Switching review off also takes Anthropic's approval, and an organization without it receives `approval_required` in `error.details.error_code`. The code for the first problem, review left on, is `human_review_on_with_external_storage`.